**Briefing: page 2 of the earnings-preview-beta report**

*What it belongs to.* The S&P Global partner-built plugin in Anthropic's anthropics/financial-services repository includes a skill called earnings-preview-beta. Its report-template.md is the starting HTML for a single-company earnings preview, filled with data, charts and narrative drawn from the research of the skill's Phases 1-5.

*Where page 2 sits.* It follows the cover and thesis on page 1. After it come the sequentially numbered figures of pages 3-5, headed "Financial & Competitive Analysis", and then the "Appendix: Data Sources & Calculations". Page 2 itself covers consensus estimates, themes and news.

*The estimates table.* Four columns run across it: Metric, Consensus, Our Estimate and y/y (year-over-year) Change. The standard rows are Revenue, Diluted EPS, Gross Margin and Operating Income, with the gross margin change given in basis points. Below them go 2-3 company-specific KPIs, for example comp sales, eComm growth or membership revenue. The table's source line credits Kensho and S&P Capital IQ.

*The three lists.* Each holds 3-5 entries:
- Key Metrics Beyond Headline EPS, where every item should be specific with numbers.
- Themes to Watch, which are forward-looking and run to 1-2 sentences at most.
- Recent News & Developments, limited to material items from the last 60 days, each with a one-line impact assessment and sourced to Kensho.